Every month, an IT lead at a logistics company sends out a survey asking staff which add-ons they use with Claude, and half the replies never come back. She wants measured numbers instead.

The Claude API's Get Plugin Usage endpoint provides them. It returns install and invocation usage for each plugin across her organization for a given day, sorted by plugin name and split into pages. The figures cover three surfaces: Claude Code, Cowork, and Chat and Cowork unified, which means Cowork's features inside claude.ai chat.

She needs an API key that carries the `read:analytics` scope, and then she requests a UTC day:

```
GET /v1/organizations/analytics/plugins?date=2026-03-10
```

If the day's list runs past one page, she passes the response's `next_page` value as `page` to get the rest.